# Worked example: caching a long rule set in `$.model.complete`

A Claude Code mod labels bug reports through a registered `/triage` command, and its labeling rules have grown long. The rules are identical on each call, while the report changes. `$.model.complete`, the JavaScript mods API method that sends a standalone prompt to a model, supports the Claude API's prompt caching for this pattern.

Prompt caching stores the prefix, meaning the start of a request, as far as a marker called a cache breakpoint. With a breakpoint at the end of the rules, later calls read the rules from the cache and avoid the full input price for them.

The change is to turn `prompt` from a string into an array of `{ text }` blocks. `RULES` is a string that the mod defines.

```javascript
on('command.run', { command: 'triage' }, async ($, e) => {
  const r = await $.model.complete({
    model: 'haiku',
    prompt: [
      { text: RULES, cache: true },
      { text: e.args },
    ],
  })
  return { text: 'Label: ' + (r.isAnswered ? r.text.trim() : 'unknown') }
})
```

`cache: true` belongs on the final block of static content, and Claude Code sends that block with the API's `cache_control` field. The report follows the breakpoint because it varies. `system` accepts the same array form.

Three limits apply to this code:

- **Version.** Block arrays need Claude Code v2.1.292 or later. An older version rejects an array in `prompt` with an error ending in `takes { model, prompt } (host check)`, and it omits an array in `system` from the request.
- **Order.** `system` precedes `prompt` in the prefix. If the mod later adds `system`, this breakpoint covers it too, and a call whose `system` differs misses the cache.
- **Count.** A request may carry four breakpoints at most. A fifth produces an `api-error` in `r.reason`.